`IZoomVideoSDK`, the main object of the Zoom Video SDK, hands out helpers, which are objects for specific features. The Zoom plugin's Video SDK Linux guide shows seven getter methods on it, covering audio, video, share, chat, recording, live streaming and live transcription. Every one of them returns a pointer to the matching helper type.

```cpp
IZoomVideoSDK* video_sdk_obj = CreateZoomVideoSDKObj();

IZoomVideoSDKAudioHelper* audio = video_sdk_obj->getAudioHelper();
IZoomVideoSDKVideoHelper* video = video_sdk_obj->getVideoHelper();
IZoomVideoSDKShareHelper* share = video_sdk_obj->getShareHelper();
IZoomVideoSDKChatHelper* chat = video_sdk_obj->getChatHelper();
IZoomVideoSDKRecordingHelper* rec = video_sdk_obj->getRecordingHelper();
IZoomVideoSDKLiveStreamHelper* stream = video_sdk_obj->getLiveStreamHelper();
IZoomVideoSDKLiveTranscriptionHelper* transcription = video_sdk_obj->getLiveTranscriptionHelper();
```